Someone reading a Claude API latency report needs to see how much speed came with no money added and how much the extra dollars bought. That split is visible only when the best result at no more than today's cost appears next to the more expensive one: the gap between the two is what the spending buys. If the report shows only the faster, costlier configuration, the contribution of the other changes disappears from view. This mistake is called leading with the paid lever, where a paid lever means a latency change that costs money.